**Do I have to send a version header when retrieving a spend limit increase request?**

*Q: I've been using the Claude API for a while and habitually treat `anthropic-version` as mandatory. Does the Get Spend Limit Increase Request call need it, and what value should it look like?*

On this endpoint the header is optional. The Claude API's Get Spend Limit Increase Request call, `GET /v1/organizations/spend_limit_increase_requests/{spend_limit_increase_request_id}`, accepts `anthropic-version` as an optional string header. Anthropic's example request for the endpoint does include it, with the value `2026-10-21`:

```bash
curl https://api.anthropic.com/v1/organizations/spend_limit_increase_requests/$SPEND_LIMIT_INCREASE_REQUEST_ID \
    -H 'anthropic-version: 2026-10-21' \
    -H "Authorization: Bearer $ANTHROPIC_API_KEY"
```

Keeping your habit of sending the header works here, and `anthropic-version: 2026-10-21` is the form that the example shows.